A company that runs several Claude organizations has a choice to make before bringing Claude into Slack: which organization will be the one that connects. It cannot attach the same Slack workspace, or the same Enterprise Grid, to two of them at once. The reason is that Claude Tag lets a workspace or Grid pair with only one Claude organization at a time.